A board game publisher has just moved its API key into a separate workspace for the digital edition. The Go bot that posts a "see what the agent did" link to team chat still uses the URL template written on day one.

For a Claude Managed Agents session, the trace link combines a workspace and the session ID. The template below suits an API key in the Default workspace:

```go
fmt.Printf("Trace: https://platform.claude.com/workspaces/default/agents/sessions/%s\n", session.ID)
```

Because the publisher's key now lives elsewhere, the `default` segment has to be replaced with that workspace's ID. The last part of the path stays the same: `session.ID`, taken from the session that the Go SDK's `client.Beta.Sessions.New` returns.

```go
fmt.Printf("Trace: https://platform.claude.com/workspaces/%s/agents/sessions/%s\n", workspaceID, session.ID)
```